Costs throughout "Optimizing for cost and intelligence," Anthropic's Claude Platform guide, follow one default convention: US dollars at the list prices that applied when the benchmark ran, unless a note says otherwise. The chart label "notional USD" adds a detail about method. On such a chart, each request's token counts are priced at those rates, and the amounts shown are not taken from invoices.